**Q: In the Zoom plugin's virtual mic example for the Linux Video SDK, am I reading `sampleRate * 2 / 100` right as 10 milliseconds of audio?**

You are. The example, from the Zoom plugin in Anthropic's knowledge-work-plugins repository, sends 16-bit PCM audio at 32000 Hz in 10 ms chunks. The factor 2 is the number of bytes in a 16-bit sample, and dividing by 100 takes one hundredth of a second. Inside `onMicStartSend`, a callback of `IZoomVideoSDKVirtualAudioMic`, the loop passes each chunk to `Send` on `sender_`, the stored `IZoomVideoSDKAudioSender*`, and sleeps 10 milliseconds between chunks.

```cpp
char* audioBuffer = LoadPCMAudio("audio.pcm");
int length = GetAudioLength();
int sampleRate = 32000;

// Send in chunks
int chunkSize = sampleRate * 2 / 100;  // 10ms chunks (16-bit = 2 bytes)
for (int offset = 0; offset < length; offset += chunkSize) {
    sender_->Send(audioBuffer + offset, chunkSize, sampleRate);
    std::this_thread::sleep_for(std::chrono::milliseconds(10));
}
```